**New to this. What should I type first in Claude in Excel when I open a spreadsheet I've never seen?**

Ask for a tour of the workbook. This prompt works well on an inherited or unfamiliar spreadsheet:

```
Walk me through this model. What's on each tab and how does everything tie together?
```

Claude in Excel, which runs in a sidebar inside your spreadsheet, reads every tab before it responds and then explains how the tabs connect. That reading gives it full context for whatever you ask next. It also sets up the review, because after reading the workbook Claude proactively points out problems such as reconciliation gaps, duplicate entries and missing data. The shorter "Walk me through this model" is also a fine way to start.